**Before I let Claude act inside our systems via Workato, I want to check something: governance controls come with the platform, and aren't just a future promise, right?**

Right. Anthropic's case study on Workato says enterprise governance is already built into the Workato platform. It lists three elements: verified user access with role-based controls, rate limiting, and full recipe lifecycle management. According to the case study, these controls ensure that Claude can operate safely at scale. Workato's stated goal is to make AI agents powered by Claude a natural extension of the way enterprises already orchestrate their operations.